On an SSH host that carries Claude Code managed settings, Claude Desktop resumes a saved session with `/resume` only when those settings keep the session on Amazon Bedrock. Administrators can satisfy this in either of two forms. Settings with a provider list must limit `allowedProviders` to `bedrock` and `mantle`. Settings without that list must include `"parentSettingsBehavior": "merge"`. A list that names any other provider fits neither form.